# Troubleshooting Anthropic's Sandbox Runtime

The `srt` command of Anthropic's Sandbox Runtime wraps any command with security boundaries, as in `srt echo "hello world"`. Its `--control-fd` option reads config updates, one JSON line each, from an open descriptor during a run. Several of its behaviors can look like faults.

**`srt` exits with a settings error.** The settings file exists but is empty, cannot be read or does not validate. A path given with `--settings`, as in `srt --settings /path/to/srt-settings.json npm install`, must also exist. `srt` refuses to fall back to its built-in defaults because they are a different config, not a weaker one, and using them would discard everything in the file, including `denyRead`, `allowRead` and credential rules.

**An update was rejected, and the terminal does not show the line.** An invalid line is reported on stderr and dropped while the earlier config stays in force, and the line itself is written to the debug log. Debug logging is turned on like this:

```bash
srt --debug curl https://example.com
```

**The writer closed its end and the command kept going.** End of input is not an error, and the last applied config remains. In the other direction, `srt` exits with the wrapped command without waiting for the writer.

**The parent's blocking reads return `EAGAIN`.** The parent shares an open file description with `srt`, perhaps through a shell's `exec 3<fifo` or a `pass_fds` of a descriptor it still uses. `srt` makes a pipe or socket non-blocking, and the flag lives on that description. Give `srt` a dedicated, read-only end.

**A file-access change on Windows had no effect.** The ACL grant is session-wide, so the set applied at startup (`filesystem.*` plus `credentials.files`) remains. `srt` mentions the difference only under `SRT_DEBUG` and still applies the rest of the line.